**Q: How do I test that the Entra email fix for Claude actually worked?**

Run two checks. First, take a sample of provisioned people and confirm that the email in the Microsoft Entra ID provisioning log matches the format single sign-on (SSO) sends. Second, have an affected person clear browser cookies for claude.ai and log in through SSO. They should land directly in your organization's workspace. If the emails are updated and the person still can't log in, look for rogue free orgs or ghost accounts (seats provisioned under the wrong email), then clear cookies and retry. These checks are for Claude Enterprise plans and Console organizations that use SCIM provisioning.